A team building a code reviewer on Claude Managed Agents (beta) might not want to hand-write the code that executes each permitted custom tool call, posts the output back and reopens a dropped connection. The TypeScript SDK can take over those three tasks. One precaution comes first: upgrade `@anthropic-ai/sdk` to the latest version, because a runner from an earlier release can run a tool call that was refused. The feature is the session tool runner, created with `client.beta.sessions.events.toolRunner(session.id, { tools, maxIdleMs })`.